**Anthropic Terraform provider: organization resources**

The Anthropic Terraform provider, a beta tool for managing Claude Platform resources as code, covers a group that Anthropic calls organization resources. The examples Anthropic gave on Dec 3, 2026 were workspaces, service accounts, and Workload Identity Federation issuers and rules. These were offered as examples rather than as a complete list. Because the provider is in beta, the resource types and their arguments can change.